**Q: Some of our shared code lives at a network location. When I try to add that folder so Claude Code can work in it, the attempt is rejected. Did I mistype the path?**

Check the wording of the rejection. If it says the following, the type of location is the cause:

```
is a network path, which cannot be added as a working directory
```

Claude Code declines to add a network path as a working directory. The message is one of its configuration warnings, and it appears because Claude Code identified the folder that you gave it as a network path.